# Errors raised by `query()` in the Python Agent SDK

In the Python Agent SDK, `query()` returns an async iterator of messages. To handle failures, place the `async for` loop inside a `try` block and catch the error types exported by the `claude_agent_sdk` package. Four of those types are covered here.

`CLINotFoundError` says that the Claude Code CLI could not be found, and the suggested remedy is `pip install --force-reinstall claude-agent-sdk`. `ProcessError` reports a failed process and holds its exit code in `e.exit_code`. `CLIJSONDecodeError` means the response could not be parsed. `ResultError`, which needs Python Agent SDK 0.2.140 or later to catch, covers a query that ended with an error result, and its message contains the error text.

Two details shape the handler. First, `ResultError` is a subclass of `ProcessError`, so its `except` clause goes above the `ProcessError` clause. Second, the subtype is a poor guide to the cause: a refusal by the model and a failed final API request both usually carry subtype `"success"`. The handler looks at `stop_reason` first and `terminal_reason` second.

```python
import asyncio

from claude_agent_sdk import (
    query,
    CLINotFoundError,
    ProcessError,
    ResultError,
    CLIJSONDecodeError,
)


async def main():
    try:
        async for message in query(prompt="Hello"):
            print(message)
    except CLINotFoundError:
        print("CLI not found. Try: pip install --force-reinstall claude-agent-sdk")
    except ResultError as e:
        if e.data.get("stop_reason") == "refusal":
            print(f"Model declined to respond: {e}")
        elif e.terminal_reason == "api_error":
            print(f"API request failed: {e}")
        else:
            print(f"Error result ({e.terminal_reason or e.subtype}): {e}")
    except ProcessError as e:
        print(f"Process failed with exit code: {e.exit_code}")
    except CLIJSONDecodeError as e:
        print(f"Failed to parse response: {e}")


asyncio.run(main())
```